**Q: Maintenance export didn't land overnight. Does the morning pulse skip the run?**

No, it still runs. When an export is missing, the morning-plant-pulse skill in Claude for Manufacturing tells Claude to go ahead, mark that production day's stored record `data_complete: false`, and make the gap visible in two places: at the top of the page and in the trend. The missing data is never shown as a zero. The skill also does not stop to ask what to do. It asks no questions at all, because, in its words, "There is nobody there at 4am."